**Can running tool results and a beta feature share one request, or do I have to pick one?**

They can share it. Async tools on the Claude Messages API (a `tool_result` with `status: "running"` plus the wait tool in `tools`) work together with a beta feature such as server-side `fallbacks`. Make the request with `client.beta.messages.create` and send the beta header that belongs to that feature. The beta call and the header are there for the beta feature only. Async tools have no header of their own, so a program that uses no beta feature keeps calling `client.messages.create` with no beta header at all. Fallback models have their own rule when combined with async tools, so check it before enabling `fallbacks`.